**Checking whether an instruction file can be cut short in Claude Code**

Location and loading style determine whether an oversized instruction file reaches Claude only in part. A path-scoped rule qualifies whether it sits in `~/.claude/rules/` or in the project's `.claude/rules/`. So does any rules file inside a subdirectory's `.claude/rules/`. A `CLAUDE.md` or `CLAUDE.local.md` below the directory where Claude Code was launched qualifies as well, and so do its `@path` imports. All of these load on demand, which in v2.1.309 and later puts them under the per-file size limit.